**Editor's notes on a draft README for Claude Platform on AWS**

A teammate drafted a README for a project that uses Claude Platform on AWS, the Anthropic-operated service reached through AWS. Four sentences were marked for correction.

> "This is Bedrock under another name, so reuse our Bedrock settings."

Amazon Bedrock is a separate, partner-operated service. Three of its conventions do not transfer. The region must be stated, since nothing defaults to `us-east-1` the way `AnthropicBedrock` does. Model IDs carry no provider prefix, so write `claude-opus-5-6` without `anthropic.` in front. Bedrock's narrower feature availability is not a guide to what works here.

> "Generate a short-term API key that lasts for the week."

A short-term API key, minted with the token-generator package for your language and passed to the client as `api_key`, cannot last that long. Three limits compete: the duration requested, the expiry of the credential behind the key, and 12 hours. Whichever ends first ends the key, so asking for a week yields half a day at best.

> "Memory stores aren't supported for Managed Agents on AWS."

That is too broad. Managed Agents sessions in cloud environments attach memory stores as usual. The restriction covers only sessions on self-hosted environments, and those are refused at the moment the session is created.

> "If a session stops at the 6-hour mark, start a new one."

A Managed Agents session that has gone 6 hours with no user events needs reauthentication, but it can be continued. Send it a user-role event. No particular kind is required, as any event in the user role serves.